Register once, keep the ID, send it every time: that sequence ties an end customer's traffic to that customer on the Claude API. Registration is not idempotent, so your customer database has to remember the result, which is an ID starting with `uprof_`. From then on, each request made on the customer's behalf carries the saved value in a header:

```
anthropic-user-profile-id: uprof_...
```

The call that registers the customer and returns the ID is `POST /v1/user_profiles`, part of the user profiles API.